Go ahead, wait, or stop: a platform faces one of these outcomes after making a user profile for an Enterprise Frontier Safeguards (EFS) end customer on Claude Models on Google Cloud (Google managed), where EFS is a beta. It must learn which one applies before any request is sent. Going ahead corresponds to `active`, waiting and rechecking to `pending`, and an end customer who can't use EFS to `rejected`. In Python, `profile = client.user_profiles.retrieve(profile_id)` on an `anthropic.Anthropic()` client returns the profile, and the value lives in `programs.efs.status` (C# and Go: `Programs.Efs.Status`).